A restaurant owner who wants a menu app can ask Claude for one in a single sentence that mentions food categories, prices and online ordering. A user with an existing onboarding app can refer to it by name, such as 'Employee Onboarding', and ask for a welcome page, an onboarding form and a resource section for new hires. Both requests appear as sample prompts in the marketplace listing for the Jotform App Builder connector.